**Our org approved Claude's Microsoft 365 connector a long time ago, so why am I getting a permission error on certain requests?**

An earlier approval may not cover everything the connector now uses. If your organization approved the Microsoft 365 connector before Anthropic added a permission, any request that needs the added permission fails with a permission error.

The fix sits with your administrators. Contact an Owner of your Claude organization or your Microsoft administrator, and ask them to follow Anthropic's steps for approving permissions that were added to the connector. Organization approval is part of the setup for work or school accounts, since a personal Microsoft account doesn't need an administrator to set it up.